A freelance copywriter is skeptical that a senior marketer would ever praise machine-written prose. Preparing a talk on the subject, she looks for an executive on record about writing quality rather than speed.

Kipp Bodnar, Chief Marketing Officer at HubSpot, is one. In HubSpot's Claude case study he said: "One of the things we love about Claude is that it has really good taste, and marketing's all about taste." He extended the point to two kinds of writing: "The Claude models have always been very strong at writing, whether it be writing code or writing prose." Both statements are Bodnar's opinion about the Claude models as a group. HubSpot's marketing team relies on Claude projects and artifacts to centralize campaign context and create content faster.